**Seeing when an agent reads or writes its memory**

A log line like `[memory] write: /mnt/memory/shopper-preferences/preferences.md` shows a Claude Managed Agents (beta) agent saving notes to its memory store. To produce such lines in Python, test whether a tool call's `file_path` or `command` input contains "/mnt/memory/", the path under which stores are mounted, and print the tool's `name` with the target. Those tool calls arrive in the session stream as `agent.tool_use` events.

```python
def log_memory_access(event):
    if event.type == "agent.tool_use":
        inp = event.input or {}
        target = inp.get("file_path") or inp.get("command", "")
        if "/mnt/memory/" in str(target):
            print(f"[memory] {event.name}: {target}")
```